Budget season has a hospital finance analyst looking for published figures on how much AI has saved in chart review. Anthropic's Carta Healthcare case study gives two headline numbers for clinical data abstraction, meaning the extraction of registry answers from medical records. With Claude, Carta Healthcare reduces the time that abstraction requires by up to 66% while improving data quality, and the cost savings on abstraction work are given as "+50%." The 66% figure is an upper bound, so the analyst should quote it with the words "up to." The case study adds a result that is not a percentage: Claude enabled Carta to process clinically complex questions that were previously impossible to automate.